**Reading `global.anthropic.claude-opus-5-6` piece by piece**

`global.anthropic.claude-opus-5-6` is the inference profile ID that calls Claude Opus 5.6 on Amazon Bedrock's `bedrock-runtime` endpoint. It has three parts: the prefix `global`, a period, and the base model ID `anthropic.claude-opus-5-6`. The prefix decides where AWS routes the request through cross-region inference (CRIS). Prefixes are `global`, `us`, `eu`, `jp` and `au`, and not every model takes all five. In a direct HTTP call, the ID sits in the URL path:

```text
https://bedrock-runtime.us-west-2.amazonaws.com/model/global.anthropic.claude-opus-5-6/invoke
```